US staff authenticate with Okta, European staff authenticate with Microsoft Entra, and all of them have northwind.com email addresses. A Claude parent organization in this position can route the single domain through both identity providers (SSO applications) and set each to "Only people in its SCIM directory", so every user sees just their own region's provider at sign-in. This two-region arrangement is one use of split domains, a beta feature on Enterprise plans and Claude Platform that requires the parent organization to be enrolled in centralized management.